**New to the Claude API and budgeting a data analysis feature. Is there any free allowance for the sandbox where Claude runs code, and what's the rate after that?**

There is. Each organization receives 1,550 free hours of code execution tool usage per month. Anything beyond 1,550 hours is billed at $0.05 USD per hour, per container.

For example, 2,000 hours of container time in a month leaves 450 billable hours, which comes to $22.50. These charges are tracked separately from token usage, and execution time has a 5-minute minimum. Time-based billing applies to requests without `web_search_20260209` or `web_fetch_20260209` (or later). When either tool is in the request, code execution adds no charge beyond standard token costs.